Writing one million tokens to the cache costs a Claude Haiku 4.5 user $1.25 with the 5-minute option or $2 with the 1-hour option, and reading one million cached tokens costs $0.10. A spreadsheet that covers several Claude models needs a separate read price for each, since no single figure holds for all of them. Claude Fable 5.2, as one example, charges 2.5% of its base input price. The dollar amounts above are the prompt caching rates of Claude Haiku 4.5 alone.